A retry library that runs on Amazon Bedrock today and on Microsoft Foundry next quarter can keep the same beta value for fallback credit, the Messages API beta that cuts the cost of retrying a refused Claude request on another model. The same holds for the Claude API, Claude Platform on AWS, Amazon Bedrock (bedrock-runtime) and both Google Cloud offerings, Anthropic managed and Google managed. The value that all of them list is `fallback-credit-2026-07-01`, sent with the original request and again with the retry.